To separate usage of private, organization-shared and public skills on claude.ai, a Claude Enterprise administrator can filter on the values `private`, `organization` and `public`, for example `filter[]=share_status:public`. Skills used solely in Claude Code or Office have no such status and show null, as do rows for an organization that does not yet have share-status reporting. The response field and filter dimension are both named `share_status`, on Get Skill Usage (`GET /v1/organizations/analytics/skills`), the beta Claude API endpoint that needs a key with the `read:analytics` scope.